**Q: A directory listing on our MCP server turned up a file that wasn't in the skill's manifest when we loaded it. Can I just add it and let the model read it?**

No. The MCP Skills extension says hosts MUST NOT treat a live `resources/directory/read` result as extending the retained manifest, which is the file list in the entry that the host kept when it loaded the skill. Hosts also MUST NOT expose newly listed files as part of the skill.

To gain access to the new file, refresh the skill entry, which `skills/get` does, and then obtain any required user approval. Until both steps are done, the file stays outside the skill even though the server lists it.